Eager to see several agents cooperate, a machine learning engineer named Kwame opened one of the later Python notebooks in the Claude Cookbook's Agent SDK series. Within a few cells he met ideas he had not seen before and started searching the web for each one.

His trouble comes from how the series is organized. Every notebook in this series about the Claude Agent SDK builds on the one before it and adds new concepts and capabilities, so the recipes are meant to be taken in order. Kwame should go back to the first recipe, the one-liner research agent, and work forward from there. That route leads from a simple research agent up to the multi-agent systems he wanted to see.